**Questions and Answers: Where Does the Work Happen in Claude Managed Agents?**

*When my agent runs a bash command, which machine executes it?*

The container does. In Claude Managed Agents, a container is an isolated compute instance that serves as the workspace for the agent's tools, so bash commands, file operations and code all execute there.

*Is Claude's reasoning loop inside that container too?*

No. The agent loop, meaning Claude together with its tool calls, runs on Anthropic's orchestration layer. The loop reaches the container only by issuing tool calls against it.

*Which endpoint creates a container?*

None does. The product has four core concepts, and only three of them come with an endpoint: agents at `/v1/agents`, sessions at `/v1/sessions` and environments at `/v1/environments`. The container is the fourth concept and has no endpoint of its own.

*Then how do I describe the container I want?*

Use an environment. An environment is a template that holds the configuration used when containers are provisioned, and you manage it through `/v1/environments`.

*Does the environment also say which tools Claude has?*

The tools belong to the agent's definition. An agent is a persisted, versioned object that sets out capabilities and persona through its model, system prompt, tools, MCP servers and skills. The agent object defines the tools, the environment configures container provisioning, and the container is where the tools execute.

*Can I start a session first and define the agent afterwards?*

You cannot. The agent has to exist at `/v1/agents` before any session can begin.